A test suite for a hiking-map assistant asserts that every result with text and tab details produces a tab summary for Claude. Two tests keep failing: one that enlarges a trail legend, and one that runs after the last page was closed.

Neither failure is an executor bug. In the browser use tool (`browser_toolset_20260801`), the summary is the Tab Context footer that the API renders from your `browser_state` block, and it is deliberately skipped in these cases:

- A `zoom` result never gets the footer, even with the block attached. Download lines from `state_changes` still render on it.
- A result whose `tabs` list is empty, on a call that carried no `tab_id`, gets none because there's no tab to name.

Adjust the assertions for both. A third case to allow for is an image-only result that reports no download event.